A finance director at a university is weighing whether an AI assistant would help administrative staff or only professors and students. She also wonders what staff would do with any time saved. Jeff Rubin, Senior Vice President and Chief Digital Officer at Syracuse University, shared an anecdote on both points from the university's rollout of Claude to all staff. One of Syracuse's budget planning officers told Rubin's team that what used to take him hours he now did in minutes with Claude. A colleague of Rubin's asked whether he had gone home early. The officer said no: he got more work done. The account is Rubin's retelling of one staff member's experience.